Going over the regular rate limits on the Claude API gets a request declined, and a capacity commitment does not exempt it. Running short of committed capacity has a milder result, since the request falls back to standard tier. The reason for the first outcome is that requests assigned to Priority Tier, the legacy prioritized tier no longer sold to new buyers, draw on the normal rate limits as well as on the committed capacity.